The words `cannot downgrade` show up in the log while a bakery-wholesale company tries to put its previous release of self-hosted Claude Managed Agents back in place. The developer's first thought is to retry until it works.

Retrying is the wrong response. When the log contains `cannot downgrade`, the redeploy ends there and the database backup has to be restored instead. An old release that refuses the migrated database leaves it unchanged, so the restore remains possible, though it loses everything written since the backup started.

Where the message appears depends on the platform. On Kubernetes it is in the migration job's log, where `$server` is the server Deployment's name, and the developer waits for Helm to fail before restoring:

```bash
kubectl -n cma-server logs job/$server-migrate
```

On Docker Compose, it appears after `docker compose up --build -d` fails:

```bash
docker compose logs
```